The Early Reachability Audit in the Claude Security plugin for Claude Code classifies every code path according to three boundaries: authentication, interaction and protocol state. For each path, the question is which of these boundaries it can be reached before. A path that is reachable before a given boundary is called "early" against that boundary, and the term is always applied relative to a particular one of the three.